"Think harder about this" appears five times in the instructions of a train-timetable planning assistant, because its developer couldn't find another dial to turn. She had passed the model as a bare ID string and saw nowhere to put one.

Claude Managed Agents (beta) has an effort level setting for agents, and it lives inside the object form of `model`. Instead of the plain string, she passes an object holding the `id` and an `effort` field. Five levels are accepted: `low`, `medium`, `high`, `xhigh` and `max`.

The value can be a level string:

```json
{"id": "claude-opus-5-6", "effort": "high"}
```

It can also be an object such as `{"type": "high"}`:

```json
{"id": "claude-opus-5-6", "effort": {"type": "high"}}
```

She can use either form as the `model` value when creating the agent.